**The `plugins` field in a Claude Code plugin eval case**

`plugins` lists the plugin directories that a `claude plugin eval` case tests. Each path is relative to the case directory. With the field unset, the default is the nearest enclosing plugin. If that auto-detection doesn't find your plugin, set the field explicitly in the case's `prompt.md` frontmatter, as shown below. Plugin evals are available in Claude Code v2.1.269 or later.

```yaml
---
plugins: ["../.."]
---
```